In the newsroom's Slack channel, copy editor Amara pastes the same reminder into every request to Claude: use house style and keep headlines short. Colleagues forget it and get inconsistent results.

Claude Tag gives each channel a **Channel instructions** field, which is the place for a reminder that belongs to one channel. Amara clicks **Configure** in the footer of any Claude reply in the channel. That opens the channel's Configure page on claude.ai, where she enters the guidance in **Channel instructions**.

By default she doesn't need an admin role. Editing is open to anyone who is both in the channel and a member of the Claude organization, so a freelancer in the channel who isn't an organization member doesn't qualify. An admin can also restrict editing to admins, and in that case Amara has to ask one to make the change.